When a scheduled task run or project chat hits an overloaded or failing model, the fallback candidates are limited to at most two other Opus models and one Sonnet model from the administrator's list. A model is skipped if its context window is smaller than the window the work uses. Among the rest, Claude Desktop on third-party (3P) 20.10192.0 or later favors the newest models, unless the administrator has flagged preferred entries, which rank ahead of them. The flag that steers this choice is `isFamilyDefault`.